**Worked example: two routes by which HubSpot adopted Claude**

Suppose a team lead wants to know how one large company decided on Claude and how its use then spread. HubSpot's Claude Platform case study supplies two routes, one for engineers and one for marketing and customer success staff.

**Route one: test on real work.** HubSpot's engineering team assembled a battery of engineering tasks taken from real HubSpot work and ran them as internal benchmarks. The result it reported concerned human intervention: Claude consistently needed the least of it to arrive at finished solutions. Francesco Signoretti, Engineering Lead on the Developer Experience AI team, said Claude Code did a superior job compared to some of the other tools HubSpot was developing or trying. Both findings are HubSpot's own.

**Route two: build a project that others can pick up.** In marketing and customer success, Claude projects were the catalyst. Chief Marketing Officer Kipp Bodnar described the hard part as finding the right context and creating a project with strong instructions. Once someone had done that, he said, the project simply started getting used and adopted, and such projects covered the tangential use cases that other teams needed.

**What followed.** The case study reports that HubSpot built hundreds of Claude projects across its teams to centralize context and best practices. It also lists faster developer onboarding, with new engineers shipping to production sooner, and a change in customer success conversations, which shifted from focusing on the product to focusing on business outcomes.